**An accuracy of 0.8167 at question 60**

Sixty questions into a set of 100, around 6.5 minutes after starting, a recorded test of a retrieval augmented generation (RAG) pipeline stood at 0.8167 accuracy, each question having taken approximately 6 to 7 seconds. Claude 3 Haiku wrote the answers and Claude 3.5 Sonnet graded them, so a re-run on current models gives different absolute numbers. The figure is the running accuracy printed by the end-to-end evaluation in the Claude Cookbook's RAG guide, published July 2, 2024. That guide suggests skipping the full end-to-end evaluation to conserve tokens.